Python developers don't have to build InvokeModel's `anthropic_beta` body array by hand when they use Claude on Amazon Bedrock's `bedrock-runtime` endpoint. The Anthropic SDK fills the request body from the `betas` list given to `client.beta.messages.create`, which also takes the parameter that belongs to the chosen beta. For a model numbered 4.6 or lower, like Claude Opus 4.6, first install the last major version before API version `2026-10-21`.

```bash
pip install -U "anthropic[bedrock]<2"
```

```python
from anthropic import AnthropicBedrock

response = AnthropicBedrock(aws_region="us-west-2").beta.messages.create(
    model="global.anthropic.claude-opus-4-6-v1",
    max_tokens=16000,
    betas=["compact-2026-09-04"],  # the beta's name
    messages=[
        {"role": "user", "content": "Name the main entities for a recipe app."},
        {"role": "assistant", "content": "Recipe, Ingredient, and Step."},
        {"role": "user", "content": "Now suggest field names for Recipe."},
    ],
    compaction={"type": "summarize"},  # the beta's parameter
)
```